**I assumed the Word add-in comes with its own usage allowance, apart from what I use in Claude normally. Is that so?**

No, there isn't a separate allowance. Your use of Claude for Word is associated with your existing Claude account, the one you sign in with after activating the add-in, and it's subject to the same usage limits as that account.

Auto-compaction is sometimes confused with this. That feature automatically compacts longer conversations into new ones so that they don't run out of context, which concerns conversation length, while the account's usage limits still apply. Claude for Word is generally available to Pro, Max, Team, and Enterprise plans.